At noon, a developer at a grocery delivery startup rewrote the guidance that comes with Claude's dispatch tools in Slack. Ten minutes later, Claude in a session begun that morning shows no sign of the new wording, although the update call succeeded.

This is how Claude Tag Bundles work. A Bundle is a named set of access with optional instructions, and the Claude Tag API (beta, limited to Claude Enterprise organizations) can replace those instructions. The new text reaches only sessions that start after the update. A session that was already running doesn't receive it.

To test the change, the developer should check in a session that started after noon. To confirm the stored text, the developer can print `bundle.instructions` on the Bundle that the Python SDK's `client.beta.organization.claude_tag.bundles.update` call returns.